A junior estimator at a machine shop emails her manager a price of $14,720 for a custom job. The manager replies with one question: where did that number come from? She would have to rebuild the whole calculation to answer.

The quote-build skill in Anthropic's Claude for Manufacturing plugin is designed around this problem. Its cost buildup reference says that "cost basis shown" is the whole point of the skill. Every line of a quote carries its source and its assumption, because an estimator will not trust a number with no derivation and cannot defend it to a customer. A bare *$14,720* is useless. A usable version reads *$14,720, of which $6,100 is material at the price we paid on PO-8841 in June, plus 8% scrap allowance*. That version is defensible, and a manager can accept it without re-deriving it.